While chasing a bug, Dmitri switched on verbose logging for his team's Model Context Protocol (MCP) server. A week later he notices full access tokens sitting in the log files. He also remembers that the team's client saves its tokens in an ordinary settings file.

Both habits open the door to token theft. An attacker who obtains tokens stored by an MCP client, or tokens cached or logged on an MCP server, can reach protected resources with requests that look legitimate to the resource server.

For this reason the MCP authorization specification (version 2026-07-28) says that clients and servers alike MUST implement secure token storage and follow OAuth best practices as outlined in OAuth 2.1 Section 7.1. Dmitri stops writing tokens to the logs, reviews the server's cache, and reworks the client's token storage against Section 7.1.